**Q: After a configuration search on our Claude API workload, the winner combines four changes. Which of them deserves credit for what?**

After a search, express each kept change's contribution as how the result moves when that change alone is removed from the configuration.

There is a second form, which applies when each change was measured alone against the current setup. In that case, give the change's own measured ratio and label it as measured alone. The label matters because latency effects don't simply add, so a reader shouldn't take standalone ratios as shares of the combined result.

List these contributions under each reported result, and work from the runs you have: no billed run is made just to fill in the report.